`anthropic.BetaToolResultBlockParamContentUnion` is the first return value of the Go tool handler shown here for the Claude SDK's beta tool runner, and an `error` is the second. The handler is the third argument of `toolrunner.NewBetaToolFromJSONSchema`, after the name and description.

```go
searchDocuments, err := toolrunner.NewBetaToolFromJSONSchema(
	"search_documents",
	"Search documents for relevant information.",
	func(ctx context.Context, input SearchDocumentsInput) (anthropic.BetaToolResultBlockParamContentUnion, error) {
		return anthropic.BetaToolResultBlockParamContentUnion{
			OfText: &anthropic.BetaTextBlockParam{
				Text:         fmt.Sprintf("Found 3 documents matching: %s", input.Query),
				CacheControl: anthropic.NewBetaCacheControlEphemeralParam(),
			},
		}, nil
	},
)
```

Filling `OfText` with a text block whose `CacheControl` is set requests prompt caching. The outer `tool_result` block's `cache_control` is not currently settable through the Go runner.